**`end_turn` and `retries_exhausted` stop reasons (Claude Managed Agents, beta)**

`end_turn` and `retries_exhausted` are two values of `stop_reason.type` on a `session.status_idle` event in the Claude API's Managed Agents beta. With `end_turn`, the agent completed its turn naturally and is ready for the next user message. With `retries_exhausted`, the turn ended because of errors: either repeated errors used up the retry budget, or an error escalated to `retry_status: 'exhausted'`.

```json
{
  "type": "session.status_idle",
  "stop_reason": { "type": "retries_exhausted" }
}
```